A radio station's scheduling assistant handles playlists and ad slots well, yet it never touches the studio-booking tools that exist on the same internal server. The setup script asked the server for its tools once and took the reply as complete.

Some Model Context Protocol (MCP) servers return their tool list in pages. When such a server is wrapped as custom tools for Claude Managed Agents (beta), two pieces of code read that list, and both must cover it fully. The script that creates the agent declares every page as `custom` tools. The self-hosted sandbox worker, which serves the calls, must list those same pages.

Fixing only the declaration leaves a gap. The worker answers just the tools registered with it, and a call to a declared tool that nothing serves pauses the session with a `requires_action` stop reason until a result is posted.